**I was about to wrap the example's bash calls in try/except for failing commands. Don't they throw when a command fails?**

Command failures come back as values. In Anthropic's Python orchestration mode example for the Claude API, the bash handler returns a pair, `(output, is_error)`, and sets `is_error` to True in three situations:

- The command outlasts `BASH_TIMEOUT_SECONDS` (60), giving "command timed out after 60s".
- The process exits nonzero, and the output starts with "(exit code N)".
- The `command` input is missing, empty or not a string, giving "bash error: no command was provided."

Check the flag rather than waiting for an exception in these cases. To trace what ran, watch stderr, where each command is printed as `[bash] <command>` before it executes.